**Reviewing a v2 TypeScript MCP server for disallowed patterns**

When checking a TypeScript MCP (Model Context Protocol) server built on SDK v2, five findings call for a fix:

- an `McpServer` created at module scope, returned from the server factory function and reused across HTTP requests
- a `StreamableHTTPServerTransport` wired up by hand
- Zod 3, or an import from `zod/v3`
- a raw-shape schema, that is, a plain object like `{ q: z.string() }` given as `inputSchema`
- any import from `@modelcontextprotocol/sdk/...`

All five are ruled out by the Node/TypeScript guide for SDK v2 in Anthropic's mcp-builder skill.